**Which control wins for subagent caching**

A platform engineer named Dana finds `ENABLE_PROMPT_CACHING_1H` in her team's setup, alongside a settings file containing `"subagentPromptCacheTtl": "5m"`. She needs to know which of those two decides the cache lifetime for Claude Code's background work.

For requests outside the main conversation (subagents, workflows, and helper requests such as compaction and session titles), Claude Code ranks these controls from strongest to weakest:

1. `FORCE_PROMPT_CACHING_5M`, above everything else
2. `CLAUDE_CODE_SUBAGENT_PROMPT_CACHE_TTL`
3. the `subagentPromptCacheTtl` setting
4. `ENABLE_PROMPT_CACHING_1H`, which asks for the one-hour lifetime on every request

In Dana's case the settings key outranks `ENABLE_PROMPT_CACHING_1H`, so its five-minute value wins between the two. To override the key for one session, she can use `CLAUDE_CODE_SUBAGENT_PROMPT_CACHE_TTL`. The settings key needs Claude Code v2.1.242 or later.